Every so often, the backend of a translation marketplace crashes between two steps: it has opened an agent run but has not yet sent the job text. Empty runs pile up.

Claude Managed Agents (beta header `managed-agents-2026-04-01`) can merge the steps. The optional `initial_events` field on CreateSession sends events at creation and starts the agent loop in the same call:

```json
{
  "agent": "agent_abc123",
  "environment_id": "env_abc123",
  "initial_events": [
    { "type": "user.message", "content": [{ "type": "text", "text": "Translate this product blurb into Portuguese." }] }
  ]
}
```

The list holds at most 50 events, and only `user.message` and `user.define_outcome` are accepted. Validation is all-or-nothing, so one invalid entry fails the whole list rather than being skipped. In the Python and TypeScript SDKs the method is `client.beta.sessions.create`.